**A lost CA whose key may be exposed**

An install of a Claude Enterprise MCP tunnel lost its certificate authority (CA), and one entry for it remains under **Certificates**. Normally that entry is explained and raises no alarm. The picture changes if the CA's key could be exposed: the entry then loses that status and ranks with CAs that nobody can explain. Revocation alone doesn't settle such entries, and the operator must also respond to a compromised tunnel. A research preview tunnel falls under this guidance from release 3.0.0.